Fastmail has a listing in the Claude marketplace, where it is described as "An MCP server for Fastmail customers and accounts". MCP is an open standard for how AI clients talk to external data and tools. Fastmail says that once Claude is pointed at this server, it carries out a user's requests against that person's real Fastmail account.